`zoom-oauth`, the authentication reference skill in the Zoom plugin for Claude, links to five supporting files. RUNBOOK.md is a 5-minute runbook of preflight checks to run before deep debugging. The page concepts/oauth-flows.md explains which flow to use and how each works, and concepts/token-lifecycle.md covers expiration, refresh and revocation. The production examples link, examples/s2s-oauth-redis.md, is labelled as covering Redis caching, MySQL storage and auto-refresh. Error codes 4700-4741 are handled in troubleshooting/common-errors.md.